`reason_code` is a field in the downtime record contract (version 3) of the claude-for-manufacturing plugin, kept in Anthropic's claude-plugins-official GitHub repository. It holds the plant's own code for a machine stoppage, carried verbatim. The skill that emits the record, `breakdown-diagnosis`, must not remap that code to a canonical vocabulary when it hands the record to the consuming skill, `daily-production-report`. The contract's sample record shows a plant code passing through untouched:

```yaml
reason_code: MECH-04
```